Removing the Open POs and Forecast Risk sections from StockPilot's weekly inventory format, and putting the actions taken first, gives the everyday version of the report. Its content is a list of low-stock items with the action taken per SKU, closed by a single summary notification. Anthropic's weekly-report skill, in the anthropics/cwc-workshops repository, names this cadence Daily.